The PKCE (Proof Key for Code Exchange) pair in the Zoom plugin's Zoom Apps security guide (anthropics/knowledge-work-plugins) is generated with the Node.js `crypto` module. The verifier is 32 random bytes encoded as hex. The challenge is the SHA-256 hash of that verifier, encoded as `base64url`. The verifier is then saved server-side in `req.session.codeVerifier`.

```javascript
const crypto = require('crypto');

const verifier = crypto.randomBytes(32).toString('hex');
const challenge = crypto.createHash('sha256')
  .update(verifier)
  .digest('base64url');

req.session.codeVerifier = verifier;
```